An enrollment link under `platform.claude.com/user-profiles/enrollment/`, an expiry time and an object type are what come back in this sample reply from the Claude API:

```json
{"expires_at": "2026-03-15T10:15:00Z", "type": "user_profile_action_url", "url": "https://platform.claude.com/user-profiles/enrollment/M3J0bGJxZ2ppMnptbnB1"}
```

The link in it can be opened by any holder until 10:15 UTC on March 15, 2026. It is an example 200 response to a request with the `enroll_end_user` action, sent to the Create Action URL endpoint.